**One place for connectors, Claude-powered products and service partners**

Someone who uses Claude may be looking for a connector or plugin, for an agent or product powered by Claude, or for a service partner. Anthropic brought these three categories together in a single location called Claude Marketplace. The company's changelog on claude.com announced that Claude Marketplace was available and described it as bringing all three groups "into one place."